A customer quality representative must send a buyer a corrective action report on a returned shipment of valves. She asks how much of it Claude will fill in and whether anything could go out without her seeing it.

The root-cause-capa skill in the Claude for Manufacturing plugin drafts the 8D, a report whose parts are numbered D1 to D8. It populates D1–D5 and D7. It leaves D6 and D8 as placeholders, so she should expect those two parts to be unfilled in the draft.

The version meant for the buyer is the customer pack. The skill redacts it as a reviewable diff, which lets her inspect the redactions, and the pack is approved before anything leaves. This matches the plugin's general rule in its README: every skill that would change something pauses first, and nothing is applied, sent or written to your systems without your say-so.